Before release, a QA engineer for a plant-identification chatbot samples logged Claude API requests, picking the first message of each conversation because those are easiest to extract. The test reports no lost reasoning at all.

The result is empty. Preserved thinking checks a `thinking` block only when it is replayed, verifying that the conversation before it is unchanged, and the first request of every conversation replays nothing. Two other samples are just as hollow: short turns may return no thinking block, and a harness (the code assembling requests) that strips thinking leaves nothing to check.

She should sample later turns that send thinking blocks back, and on every run read the replayed-thinking count before the drop count. A low drop count says something only when thinking was actually replayed.